Deciding whether to trust a community-written legal skill is left to the user, but the user gets help with finding and evaluating it. Ahead of any install, each skill's raw text is displayed, a scan checks it for prompt-injection patterns, and it is assessed against the Legal Skill Design Framework. This is how the Legal Builder Hub plugin in Anthropic's `claude-for-legal` GitHub repository handles every community skill it offers for installation.